**I'm logging thinking token counts from each assistant message as it streams in the TypeScript Agent SDK, and the numbers make no sense. Where should I be reading them?**

Read them from the `usage` of the result message. On streamed assistant messages, the `output_tokens_details` breakdown is only a placeholder from `message_start` and holds no real count. `output_tokens` on those messages has the same limitation, so move that reading to the result message as well.

Once you switch, be careful with zeros. On the result message, `thinking_tokens` shows `0` when the model or provider reports no breakdown, which means a zero doesn't prove that no reasoning took place. The `output_tokens_details` field is part of the `Usage` type and requires TypeScript SDK v0.3.228 or later, the release that bundles Claude Code v2.1.228.